It's late Friday, and Fatima has six cleanup jobs for her open-source library. She wants to hand them over and leave, without sitting there approving the start. One of the jobs should also recur from now on.

Claude Code Projects supports both wishes. It's in public beta on Pro, Max, Ultra, Team, and Enterprise plans, and it gives her one ongoing conversation where Claude starts a thread (a separate working session) for each task.

Fatima sends the batch of tasks, tells Claude to start without asking her to confirm, and walks away. On her return, any threads that need her are under **Waiting on you** in the Overview pane. For the recurring job, she asks Claude to put that part of the work on a schedule as a cloud scheduled task.